Finding out why a change was made to a codebase is the purpose of one plugin in the Claude marketplace. It works by connecting commits to the Claude Code conversations behind them, and it covers commits in Diversion as well as commits in synced Git repositories. That plugin is called Diversion, and dv is a requirement for using it.